The Admin API's create-invite call, `POST /v1/organizations/invites`, normally emails an invitation to join a Claude Enterprise (claude.ai) organization. It has an exception tied to how the organization gets its users. When the organization's identity provider provisions users automatically, through either JIT or SCIM, the organization cannot create invites with this endpoint. Holding an Enterprise Admin API key with `write:members` doesn't lift that restriction.